**Q: Before I add Claude's memory tool to our agent, what do I gain and what does it cost me?**

The gain is cross-session persistence. With the Claude API's `memory_20250818` tool, whatever the agent chooses to save in `/memories` comes back in a later session with lossless fidelity, exactly as written. That fidelity covers only what was saved; anything the agent left out of its notes isn't there.

There are two limits to plan for. First, memory gives no help with context growth inside a session, so tool results and messages still accumulate in the current window. Tool-result clearing (dropping old tool outputs) and compaction (summarizing the conversation) handle that. Second, every memory read and every memory write is a tool call, which adds overhead.